`anthropic-storage-broker-transcripts` is the one Anthropic role that may assume the transcripts role with the source identity (session job label) `anthropic-efs-transcripts-removal`, in the Enterprise Frontier Safeguards (EFS) setup for a customer-held Amazon S3 bucket on Claude Platform. The limit comes from `OnlyNamedRolesMayRemove`, a Deny statement on `sts:AssumeRole` in the role's trust policy. The review role's trust policy has a statement of the same name. It blocks `anthropic-efs-review-removal` for every caller other than `anthropic-review-broker-cases` and `anthropic-review-broker-aws`.

```yaml
ArnNotEquals:
  aws:PrincipalArn: ["arn:aws:iam::804820989669:role/anthropic-storage-broker-transcripts"]
StringEquals:
  sts:SourceIdentity: anthropic-efs-transcripts-removal
```